**Q: I assumed that once Datadog's agents could run for days, humans dropped out of the loop. Did they?**

No. According to claude.com's July 2026 article on Datadog, approaches like Claude Managed Agents did let Datadog's agent sessions run longer, sometimes for days, and the agents became significantly more useful. Humans were still needed, though, to bridge the gap between agent execution and tools designed for humans. Each agent also invented its own tools, its own glue code and its own conventions. Sesh Nalla, Datadog's VP of engineering, said he came to feel the company "needed something more structural," and he presents Temper, Datadog's kernel for agent-written specifications, as that structure.